`ListToolsResultResponse` is the message a server sends back when a `tools/list` request succeeds in the Model Context Protocol (MCP) 2026-07-28 schema. `tools/list` is the client's request for the server's tools. The response has three fields: `jsonrpc` set to `"2.0"`, an `id` of type `RequestId`, and a `result` of type `ListToolsResult`.

```typescript
interface ListToolsResultResponse {
  jsonrpc: "2.0";
  id: RequestId;
  result: ListToolsResult;
}
```